**We use Claude on Google Cloud (Anthropic managed). How do I authenticate when uploading a new skill version, and where does my workspace go?**

Use a Google access token from `gcloud auth application-default print-access-token` as the bearer token. The project and the workspace ID both go in the URL, ahead of the Create Skill Version path:

```bash
curl https://claude.googleapis.com/v1/projects/$ANTHROPIC_GOOGLE_CLOUD_PROJECT/locations/global/workspaces/$ANTHROPIC_GOOGLE_CLOUD_WORKSPACE_ID/invoke/v1/skills/$SKILL_ID/versions \
    -H 'Content-Type: multipart/form-data' \
    -H 'anthropic-version: 2026-10-21' \
    -H "Authorization: Bearer $(gcloud auth application-default print-access-token)" \
    -F 'files[]=@/path/to/file'
```

The location segment in this URL is `global`, and `/invoke` comes just before `/v1/skills/$SKILL_ID/versions`. Upload the skill's files under `files[]`. They must be in a single top-level directory that has SKILL.md at its root.